**`max_tokens` versus a brevity prompt for the advisor tool**

The advisor tool (`advisor_20260301`, beta on the Claude Messages API) offers two ways to limit the guidance an advisor model gives an executor model. `max_tokens` on the tool definition is a hard ceiling, suited to cases that need a guaranteed bound for cost or latency. A prompt line such as "Advisor: please keep your guidance under 80 words" is a soft request. Use the prompt, or both together, to bias toward brevity without risking a mid-thought cut.